**`prefix_mismatch_behavior` on Claude Fable 5.2**

`thinking.block_binding.prefix_mismatch_behavior` controls what happens when a Claude Fable 5.2 request fails the prefix check, meaning it sends thinking blocks back after an edit to `system`, `tools` or earlier messages. The default, `"error"`, returns a 400 error and suits production when a mismatch can only mean a bug in your code. The value `"drop_block"` drops the affected blocks and continues without that reasoning. It is a stopgap, since dropping blocks can raise output tokens, and it requires this beta header:

```text
anthropic-beta: thinking-binding-controls-2026-08-01
```